**Q: "Sign-in not completed" in Claude for Government doesn't tell me much. How do I find out what actually failed?**

That page has two meanings: the sign-in was canceled, or the exchange between Claude for Government and your agency's identity provider failed. The identity provider is the service that signs members in over SAML 2.0 or OpenID Connect, such as Microsoft Entra, Okta, or ADFS.

To narrow it down, the tenant administrator who manages single sign-on should run **Test sign-in**, which names the likely cause.